**Q: Before I add the Swagger Contract Testing plugin, I want to check something. It's marked Verified, so Anthropic has confirmed who the developer is, right?**

That's correct. Swagger Contract Testing, the Claude marketplace plugin for PactFlow and Pact contract testing, has the Verified developer tier. The marketplace explains the label this way: "Verified plugins come from developers whose identity Anthropic has verified." The statement concerns the identity of the developer behind the plugin. If you are browsing the marketplace by category, Swagger Contract Testing is listed under three of them: Engineering, APIs and Code.